**Q: My usual trick for steering output is to start the assistant's reply for it and set a fixed thinking budget. Will that carry over to Claude Mythos 5 or Claude Fable 5?**

No. Both models launched on June 9, 2026 with adaptive thinking as their only thinking mode, and neither half of your trick is supported. Writing the start of the assistant's reply is called assistant prefill, and it returns a 400 error. A manual extended thinking budget also returns a 400 error.

Turning thinking off is not an option either, because this setting is not supported on either model:

```
thinking: {"type": "disabled"}
```

Remove prefill, manual budgets and that setting from requests to `claude-fable-5` and `claude-mythos-5`.